Part 1 of Anthropic's Ship Your First Managed Agent workshop includes an optional step that changes the behaviour of the commander, the agent behind the dashboard's SRE Agent panel. The participant gives Claude Code this prompt:

```
make the commander end every answer with a one-line status for an exec
```

To see the effect, the participant starts a new session and asks the question again. The agent ID stays the same, and the change publishes version 2 of the agent.